Converting a resolved issue into a knowledge base article is one task a support team can hand to Claude through a plugin, alongside ticket triage, response drafting, packaging escalations and researching customer context. Intercom, HubSpot, Guru, Slack, Jira, Notion and Microsoft 365 are the tools it connects to. Anthropic named the plugin customer-support and hosts it in anthropics/knowledge-work-plugins.